Fatima runs IT for a twelve-person software agency that builds sites for several clients. Developers want to send work to Claude remotely, and she has asked a simple question first: does one job share a machine with another, so that leftovers from Monday's project could turn up in Tuesday's?

In Claude Code cloud sessions, which run on cloud infrastructure with code from GitHub, each task runs in complete isolation. The virtual machine exists only for that specific task, so a different task gets a different environment. The machine also includes security controls such as restricted network access and protected credential handling. Fatima can tell her developers that a task on one client's repository and a task on another's each run in a virtual machine of their own.